A read-only or `acceptEdits` Bash command may be denied after an upgrade to version 0.3.347 of the Claude Agent SDK for TypeScript. The breaking change in that release covered commands with non-ASCII letters, newlines, assignments, comments, brackets or `$`. Denial follows if the session uses `dontAsk` or supplies no callback. Otherwise the command is routed to `canUseTool`.